`content_scan.reason`, a field returned by the Claude Enterprise Plugins API, is spelled differently depending on a beta header. When a request sends `anthropic-beta: ce-plugins-2026-09-01`, the values have hyphens where underscores would otherwise be, so `credential_exposure` arrives as `credential-exposure`. Some releases of the SDK and the `ant` CLI add the header automatically. Upgrading to a release that does not send it changes the values that come back.